**I'm new to Zoom development and building a React Native app where our customers tap a meeting in a schedule and join it. What does my server do, and what does the app do?**

The React Native Meeting SDK reference in the partner-built Zoom plugin, part of Anthropic's knowledge-work-plugins repository, covers this as its customer-facing mobile attendee app scenario. The user opens the iOS or Android app and joins meetings from the in-app schedule. Your backend's job is to provide a short-lived Meeting SDK JWT (JSON Web Token). The app's job is to call `joinMeeting` with the meeting number, adding the passcode when one is required.